`environment_create_disabled` and `environment_update_disabled` are two HTTP 403 error codes in the Claude platform's beta Environments API. The first means Anthropic has turned off creating environments for the organization, and existing environments still work. The second means Anthropic has turned off updating environments for the organization, and existing environments still work as they are.

```
error_code: "environment_create_disabled"
error_code: "environment_update_disabled"
```